**Q: My build finished and cron stopped touching the hold file, but the Claude Code self-hosted runner hasn't released the idle session yet. I expected it to be instant.**

The release is delayed by design. With `--hold-idle-file`, the runner keeps an idle session while the host keeps touching the file, and the hold ends three minutes after the last `touch`. Within about a minute more, the runner's log shows `idle release no longer held` and the runner releases the session.

Expect up to about four minutes between the final `touch` and the release. If it takes longer, check whether something is still touching the file. This flag requires Claude Code v2.1.311 or later, and self-hosted environments are in public beta on Team and Enterprise plans.